After installing the partner-built Zoom plugin for Claude, a freelance Kotlin contractor looks through its slash workflows, such as `/start` and `/debug-zoom`, for one about putting Zoom's chat assistant into an Android app. None of the ones he checks matches. The plugin, from Anthropic's knowledge-work-plugins repository, holds that material in the `virtual-agent/android` skill, which is marked as not invocable by the user and lists trigger phrases instead:

```yaml
name: virtual-agent/android
user-invocable: false
triggers:
  - "virtual agent android"
  - "android webview zva"
  - "zoomCampaignSdk:ready android"
  - "support_handoff android"
  - "javascriptinterface"
```

Those five phrases are the complete trigger list. They cover the product and platform together, the WebView with the abbreviation "zva", the names `zoomCampaignSdk:ready` and `support_handoff` paired with "android", and the single word "javascriptinterface". His WebView question falls under these topics, so the skill he needs exists in the plugin even though he does not invoke it himself.